**Q: We've started seeing HTTP 503s from federated connections in Claude Tag when lots of people use Claude at the same time. Is there some throttle, and is it per connection?**

There is a limit on new identity tokens, the signed tokens behind federated agent access, and it applies to the whole organization. Your organization's agents can request 1,000 tokens at once, then 200 a minute. The count covers all federated connections together, so heavy use of one connection draws on the same allowance as the others. Past that limit, a request that needs a new token can fail with HTTP 503. These numbers are current behavior and may change.